A team that wants to inspect its Claude Messages API requests, tool uses, or Managed Agents sessions inside the observability platform it already has can do so. Both the Anthropic SDK and the Claude API are able to produce traces of that activity, meaning end-to-end records of requests. The standard behind those traces is OpenTelemetry, often shortened to OTel.